When Renée, a technical writer, asks her Telegram bot for a long draft, the answer arrives as several messages. In a lively group chat she loses track of which pieces belong to her question, and she would like every piece attached to it.

The Telegram plugin for Claude Code controls this with `replyToMode` in `~/.claude/channels/telegram/access.json`. The key governs threading on chunked replies, meaning long responses that are split into several messages. It takes one of three values: `first`, `all` or `off`. With `first`, the default, only the first chunk is threaded under the inbound message. With `all`, every chunk is threaded. With `off`, all chunks are sent standalone. Renée wants `all`:

```jsonc
"replyToMode": "all"
```

She can make the same change from her Claude Code session by running `/telegram:access set replyToMode all`.